"Set up your organization" is the Enterprise Frontier Safeguards (EFS) guide on Claude Platform for companies that serve Claude to their own customers. Its scope has three parts: terms, a bucket, and workspaces. This organization setup is performed once. EFS, which is currently in beta, is available under the company's agreement with Anthropic.